An advisor pairing of Claude models, in which a cheaper executor runs the loop and consults a frontier model on hard decisions, pays off under two conditions. The capability gap between the models must be wide, and the executor must actually consult. The second condition is fragile. Lowering effort can take a pairing from consulting on most tasks to consulting on almost none, at which point it scores below the executor running alone.